Usage credits on paid Claude plans (Pro, Max, and Ultra) are billed at standard API rates, and several habits keep the cost down. Use the most efficient Haiku model or the most recent Sonnet model for most tasks, since their token costs are lower than those of Opus models. If the plan has a session limit, plan intensive work around the five-hour usage windows. Begin new chats for new topics to minimize context size, keep frequently referenced documents in project knowledge instead of re-uploading them, and start with conservative spending caps that can be adjusted later.